**Can we run Claude's Microsoft 365 connector under a service principal instead of having each person sign in?**

No. Service principal authentication isn't supported; the Microsoft 365 connector offers user-level access only. It is an Anthropic-hosted integration that reaches Outlook, SharePoint, OneDrive, and Teams through user-delegated permissions, so each person authenticates with their own account. For work or school accounts, that means a Microsoft 365 account tied to a Microsoft Entra tenant, and a Microsoft Entra Global Administrator must complete a one-time consent process before anyone in the tenant can connect. Plan the deployment around individual users connecting.